"One HWND Per Video Stream" is a practical rule for the Zoom Video SDK for Windows, set out by the Zoom plugin in Anthropic's knowledge-work-plugins repository. An HWND is a window handle. The local user and every remote user each get a separate window, and that window is passed to the matching user's `GetVideoCanvas()->subscribeWithView(...)` call.

```cpp
// Each user needs their own window
HWND selfWindow = CreateWindow(...);
HWND user1Window = CreateWindow(...);

myself->GetVideoCanvas()->subscribeWithView(selfWindow, ...);
user1->GetVideoCanvas()->subscribeWithView(user1Window, ...);
```